**I only added the `anthropic` crate to my project. Is that enough to parse Claude's JSON into my own Rust types?**

Typed structured outputs in the Claude Rust SDK need two more crates and two features. One command sets up everything:

```bash
cargo add anthropic schemars serde --features anthropic/schemars,serde/derive
```

After `--features`, each entry has the form crate/feature. `anthropic/schemars` switches on the `schemars` feature of the `anthropic` crate, and `serde/derive` switches on the `derive` feature of `serde`. The name `schemars` shows up twice for a reason: it's a crate you depend on directly, and it's also a feature of `anthropic`.

With these installed, derive `JsonSchema` (from `schemars`) and `Deserialize` (from `serde`) on your struct, and name that struct in `client.messages().parse::<ContactInfo>(params)`, replacing `ContactInfo` with your type.